A homework-help product wants its tutoring agent kept away from answer-sharing sites. The developer maintains a growing list of banned addresses, yet the same material keeps surfacing through an archived copy.

In Claude Managed Agents (beta), `blocked_domains` on a web tool (`web_search` or `web_fetch`) blocks the listed hosts along with their subdomains, and nothing beyond that. Identical content may still arrive from web archives, caches, mirrors, or related domains that nobody added. A blocklist is therefore not something to rely on for security.

The developer reverses the approach and sets `allowed_domains`, naming the hosts that are trusted. On `web_fetch` the list holds only the sites the tutor needs, and on `web_search` it holds the sites that results should come from. An archive or mirror that falls outside those domains is then excluded without anyone having to discover it first.